**Q: I understand a person gets to check Claude's output in every one of Cox Automotive's use cases, even the internal one. True?**

Yes. In all of the Claude use cases in Anthropic's case study, Cox Automotive's systems present the AI-generated content to the user for validation and acceptance. That covers the emails and texts in VinSolutions CRM, the listing descriptions in Autotrader Private Seller Exchange, the blog posts and landing pages from Dealer.com managed services, and the dataset descriptions produced for internal data governance. The step serves as an extra layer of oversight to ensure accuracy.